A single risk can turn an otherwise green report red when it names a specific customer, carries a dollar amount and has a deadline within 7 days. Without such a risk, the report's overall color equals that of its worst-rated section. This rule is the overall status rollup in `thresholds.md`, used by the business-pulse skill in Anthropic's Small Business plugin.